Your inference provider, your workers, your database, its backups and all readers of a session share one exposure in self-hosted Claude Managed Agents: each receives whatever joins the session history. That includes an access token that a tool result or another answer still contains. Such a token originates with an MCP server, which can write it into what it returns. Do not count on the Managed Agents server to strip it out, because removal doesn't happen in every case.